**If I give the team access to the console on our self-hosted Claude Managed Agents server, will everyone see everyone else's agents?**

No. Role determines what the console shows, just as it does in the API.

- **Administrators** see everything on the server.
- **People with the `developer` or `user` role** see every environment. For agents, sessions, vaults, memory stores, and skills, they see only what they created under their own sign-in.

So two developers see the same list of environments, but neither sees an agent that the other created under their own sign-in. An administrator sees both developers' agents.